**I've run incident tabletops for years, always around one bad vulnerability. Should the scenario change now?**

Anthropic's Zero Trust for AI agents guide says it should. The standard tabletop exercise assumes that one critical CVE with a working exploit hits on a Monday; the guide recommends rehearsing the version in which five hit during the same week. Intake, triage and remediation tracking need to scale to match, and the guide warns that a workflow built around a spreadsheet and a weekly meeting will not keep up. It advises planning for an order-of-magnitude increase in finding volume and rehearsing that load before it arrives.